Three tickets about a film festival's submission-sorting agent looked unrelated: a vault request refused, a memory write refused, and an entry form reported as not found. All three calls came from code in a `limited` cloud sandbox on Claude Managed Agents (beta), using an API key that a contractor's organization owned.

When another organization owns the key, the Claude API's response depends on the call. Vault and vault credential requests get a 403 starting with `The organization that sent this request is not allowed from this sandbox.` Memory store, memory and memory version requests get a 403 starting with `This credential's organization is not allowed from this sandbox or network.` File uploads and downloads get a 404 whose message names no cause.

The festival's developer should confirm which organization owns the key and, since it is another one, move these calls out of the sandbox.